Computer use, the client-side Claude API tool through which Claude operates a desktop with screenshots, mouse and keyboard, has an infrastructure prerequisite: a sandboxed computing environment. Suitable examples are a dedicated virtual machine or a container, set up with minimal privileges. Anthropic does not host this environment, so your application has to provide it and run Claude's requested actions inside it.